A research engineer wants to know which pre-release features she can switch on for her agent. She has been guessing at flag names from old forum posts.

In the TypeScript Claude Agent SDK, beta features are enabled through the `betas` option, and the `SdkBeta` type lists the ones that are available. It contains a single value:

```typescript
type SdkBeta = "context-1m-2025-08-07";
```

Her guessed names are not members of `SdkBeta`, and the one valid string has to be typed exactly, date included.

If her actual goal is a session with a 1M-token context window, the setting to use is the `model` option. She can choose a model that has that window by default, such as `claude-opus-5-5`, whose sessions compact near 400K tokens by default. Alternatively, she can choose the `[1m]` variant of a model that has one, such as `claude-opus-4-6[1m]`.